**Will a long bundled script eat my context window when the Agent Skill uses it?**

Not when Claude runs it. An instruction file in an Agent Skill can reference a bundled executable script, and Claude can run that script without loading its contents into context.

Take a PDF Skill with two files, `pdf/forms.md` (instructions) and `pdf/extract_fields.py` (the script). For PDFs with fillable form fields, `forms.md` tells Claude to run this from that file's directory:

```bash
python ./extract_fields.py <input.pdf> <fields.json>
```

The path `./extract_fields.py` refers to `pdf/extract_fields.py`. Claude reads the instruction in `forms.md` and runs the command, while the Python source, which extracts form fields and stores them as JSON, can stay out of context.